Someone who wants to look through their Claude Code session usage in an explorable HTML format can find a plugin built for that purpose in the Claude plugin marketplace on claude.com. The plugin turns session usage into an HTML report that the user can explore. It is listed under the name Session Report.